New sessions become possible again, and stopped ones pick up when their next message arrives: these are the results of ending a pause on an agent flagged by risk detection in Claude Managed Agents. The sandboxes are a different matter, since those ended by the pause are not restored. An administrator gets these results by clicking **Resume** and confirming with **Resume agent**.